Lena, a bootcamp student, pastes a sample that rolls back an agent's edits when something goes wrong. Her editor underlines one name as undefined, and she wonders which import she missed.

No import is missing. The sample is the Claude Agent SDK's "checkpoint before risky operations" pattern for file checkpointing, which rewinds files to the latest checkpoint (the UUID of the last prompt that started a turn). The name `your_revert_condition` in Python, or `yourRevertCondition` in TypeScript, is a placeholder that the example never defines:

```python
if your_revert_condition and safe_checkpoint:
    await client.rewind_files(safe_checkpoint)
    break
```

Here `client` is a `ClaudeSDKClient` and `safe_checkpoint` holds the saved UUID. Lena has to replace the placeholder before running the code. The decision to revert is her own logic, such as error detection, a validation failure or user input.